**Q: All workspaces saved with the new EFS bucket. OK to delete the old S3 bucket tonight?**

Not yet. A bucket change in Enterprise Frontier Safeguards (EFS, in beta) doesn't take effect right away, and new Sealed Safety Data can still be written to the old bucket for a while. Seeing objects in the new bucket doesn't rule this out. If you remove the old bucket or Anthropic's access to it early, you can lose new data. Keep both until everything in the old bucket is past the retention period and the bucket is no longer listed under **Storage destinations** on the Data retention page of the Claude Console. While it shows as **Draining**, keep its versioning, lifecycle rules, KMS key and IAM roles too.